**Q: We don't have any patent database hooked up. Is the freedom-to-operate triage in Anthropic's ip-legal plugin useless for us?**

No, but its scope shrinks. The `fto-triage` skill, part of the ip-legal plugin in Anthropic's claude-for-legal repository, tells Claude to include a fixed statement beginning "No patent database search was run." The statement says the triage did not hit Solve Intelligence Patents, USPTO Patents Full-Text, EPO Espacenet, Google Patents, PatSnap or any other patent corpus. It adds that a structured search across the jurisdictions in scope is required before relying on the triage for any launch decision, and that the analysis is limited to patents and applications you named or that come up in the conversation. Claude then proceeds with the first-pass claim charts. The result is never a freedom-to-operate opinion.